To make a Claude Code session start in one exact directory when a `claude-cli://` deep link is clicked, supply that directory's absolute path. A path on a network location or in UNC form will be refused. The same goes for a path that includes `..` segments or holds invisible or bidirectional control characters. The query parameter that takes this path is `cwd`.